Priya runs IT for a 40-person architecture firm. Every time someone new joins, she walks to their desk, downloads Anthropic's Claude app for Mac by hand, and later wonders which version each designer is running. She wants one place from which to put the app on everyone's Mac and keep it current.

If the firm is on a Team or Enterprise plan, she can stop making desk visits. Administrators on those two plans can deploy Claude Desktop for macOS automatically and manage installations and updates centrally. The route is a mobile device management (MDM) solution, the software that pushes apps to company computers. Priya uploads the Claude Desktop `.pkg` installer, which is the format recommended for enterprise use, to Jamf, Kandji or Microsoft Intune, and deploys it to the Macs that need it.